**Q: I'm already an ambassador for another tech company. Does that disqualify me from the Claude Community Ambassadors program?**

It depends on what that company does. Anthropic asks that Claude Community Ambassadors not also serve as an ambassador for a company whose core business competes with Anthropic's. The restriction is tied to the other company's core business, so holding an ambassador role elsewhere isn't automatically a problem. If you're unsure whether your other role counts as a competing one, mention it in your application to the Claude Community Ambassadors program, and Anthropic will follow up with you about it.